**Chat and agentic sessions (Claude Desktop on 3P)**

Chat in Claude Desktop on third-party (3P) can't escalate into an agentic session. The tools that launch Code sessions or dispatch background agent tasks are removed from the conversation. When a request needs capabilities that Chat doesn't have, Claude says so and suggests starting a task, a session type with access to granted folders and a code-execution environment.